**Q: We rely on Priority Tier for our Messages API calls and are considering Managed Agents for a new project. Does the tier setting carry over?**

It doesn't. Service tiers, which determine how the Claude API prioritizes a request, are supported on the Messages API and are not available for Managed Agents. Plan the Managed Agents project without counting on Priority Tier.

On the Messages API side, support comes with conditions. You need an existing Priority Tier commitment, since new ones aren't sold, and only select models are covered. With a commitment, Messages API requests go to Priority Tier by default, and passing `"standard_only"` as the `service_tier` value restricts a request to standard capacity.